Sales staff at a bicycle wholesaler click through the same approval prompt dozens of times a day for a company plugin's lookup tool. Their administrator wants to pre-approve it.

Claude Desktop v6.28899.2 (2026-11-19) made that possible. An `allow` in `managedMcpServers[].toolPolicy` (in a `policy-only` entry) or in `orgPluginSettings[].tools[].permission` began removing the prompt for a plugin's MCP server that Claude Code runs. It works only in Chat and in Cowork's Manually approve mode, scheduled tasks included, and the plugin must come from `allowedPluginMarketplaces`.

The administrator has to use the server's exact name, and `allow` then covers that name in every such plugin. A `"*"` tool entry also covers write tools, so naming only the lookup tool is narrower. A wildcard `ask` or `blocked` outranks `allow`. Any `allow` already set takes effect on update, so existing entries deserve a review first. Some configurations can still leave the prompt in place.